**How Claude Code cleans a peer sender's display name (TypeScript Agent SDK)**

A cap of 64 code points, marked with an ellipsis, applies to the display name of a teammate, subagent or other Claude Code session that sends your session a message. Before that cap is applied, Claude Code removes Unicode control, format and surrogate code points along with line and paragraph separators, and trims what remains. A TypeScript Agent SDK application running Claude Code v2.1.205 or later finds the normalized result in the `peer` origin's optional `name` field.